Only the itinerary export in a hiking-trip planner needs a timer; all other Claude calls just get logged. The planner has a Python backend and a C# desktop app, and the developer expects the same nesting in both.

Anthropic SDK middleware can be added for one request. Every SDK except C# places the added middleware after the client's own, so the client's middleware wraps it. In Python, with the planner's two functions:

```python
client = Anthropic(middleware=[logging_middleware])
message = client.with_middleware(timing_middleware).messages.create(
    model="claude-opus-5-6",
    max_tokens=1024,
    messages=[{"role": "user", "content": "Hello, Claude"}],
)
```

Logging runs outside timing. The copy returned by `with_middleware()` shares the client's HTTP client, so it must not be closed.

The C# SDK appends nothing. The developer sets a whole new list of handlers for that request, and they run in list order. Matching Python means listing the logger first and the timer second.